**Q: New to subagents in Claude Code. Does a subagent get the same tools as the main session? Mine has a different model and uses our org's MCP server.**

Not necessarily, and two changes in Claude Code 2.1.359 (January 5, 2027) affect your setup. First, whether a subagent gets the task-tracking tools was changed to depend on the subagent's own model rather than the model of the session that started it. Second, for subagents that use the organization's MCP server in place of their own, a `tools` list that names some of that server's tools began limiting the subagent to those named tools. So check both the subagent's model and its `tools` list.